Nadia blocked Claude from opening compiled files in her API package, and it worked until Claude created a separate checkout for a refactor. There it began reading `dist/` again.

That checkout is a worktree. Inside a worktree created from a Claude Code session started in `packages/api/`, the working directory is the worktree root, so `packages/api/.claude/settings.json` does not load. Losing its `additionalDirectories` entry is harmless, because the sibling packages are already reachable inside the worktree. The `Read` deny rules are lost too, and they need a second copy in the repository root's `.claude/settings.json`:

```json
{
  "permissions": {
    "deny": [
      "Read(./**/dist/**/*)",
      "Read(./**/build/**/*)"
    ]
  }
}
```

Worktree sessions then pick up the rules and apply them across the worktree. Nadia leaves the package-level copy in place for sessions started directly from `packages/api/`.